Shell commands in the Claude tab of Claude Desktop became subject to a check by the organization's provider in Manual mode on five further providers with v19.39161.1, dated 2026-12-17. These were Vertex AI, Foundry, Claude Platform on AWS, Claude Models on Google Cloud (Anthropic managed), and Amazon Bedrock, where the check left out Sonnet 4.5, Opus 4.1, and older models. The check applied even if the administrator had set the managed key `autoModeEnabled` to `false`.